A general counsel evaluating tools for his team asks a pointed question: if this thing has a built-in list of state rules, how stale is that list?

For the hiring-review skill in the employment-legal plugin of Anthropic's claude-for-legal repository, there is no such list. The skill does not state the law and does not store it. Substantive rules, including covenant enforceability, pay transparency, salary-history limits and exemption criteria, are researched for each hire and cited at the time of review.

The skill explains its own focus this way: "Offer letters are mostly boilerplate until they're not." It says it earns its keep in two places, the jurisdiction check and the restrictive-covenant check. So when his team runs `/hiring-review` on an offer, the skill directs Claude to look up each jurisdiction-specific rule for that hire and attach citations.